The QuickDesign skill's model picker (anthropics/claude-plugins-community) is used when more than one video model is viable. It recommends Seedance 2.0 R2V (reference-to-video), the default for multi-segment UGC, at ~480 credits per 12s.

```
1. label: "Seedance 2.0 R2V (Recommended)"
   description: "Reference labels + audio_urls voice lock + 4-15s grid. ~480cr/12s. Default for multi-segment UGC."
2. label: "Sora 2 i2v"
   description: "Cleaner native audio, but no audio_urls so voice will drift between segments. 4/8/12s only. ~700cr/12s."
3. label: "Kling 2.1 Standard"
   description: "Cheapest path. 5 or 10s only — your script needs splitting. No reference grammar."
```

Here UGC means user-generated-content style video and cr means credits.